Claude for Apple Watch can be installed from the Watch app on an iPhone if Claude doesn't appear on the watch. Anthropic gives this as the fallback to the normal way of starting, in which the user updates Claude on the iPhone and then opens Claude on the watch with the iPhone nearby.